**What slips past sensitivity label blocking in Claude's Microsoft 365 connector?**

On Claude Enterprise plans, Microsoft Purview label blocking checks SharePoint and OneDrive files, email, and attachments, but these items are neither checked nor blocked:

- File types other than Office, PDF, and MP4, such as text files, images, and archives
- Image and text attachments on an email that isn't itself blocked
- Calendar events, Teams messages, and meeting transcripts
- SharePoint pages and lists
- Files inside a folder that Claude moves, copies, or deletes
- Quoted text in replies
- Content that Claude creates

The block also reaches only people connecting with a work or school account from the connected Microsoft Entra tenant.